**Briefing: where launch-review output goes**

*Subject: the launch-review skill, product-legal plugin, Anthropic's claude-for-legal repository*

**What is produced.** The skill has Claude gather the PRD (product requirements document) and related documents, go through every category in the team's framework, and measure each finding against the team's calibration table, with novel findings flagged explicitly. The output is a review memo in house format. If a tracker is connected, a summary is also posted to the ticket.

**Destination check.** Before producing output, Claude is told to look at where it is headed. When the user has named a destination, such as a channel, a distribution list, a counterparty or "everyone", the question is whether it sits inside the privilege circle, meaning the group within which privilege protection holds. According to the skill, public channels, company-wide lists, counterparties or opposing counsel, vendors, and clients (for work product) waive that protection. For a destination that looks outside the circle, Claude should flag it and offer a privileged version for legal only, a sanitized version for the broader channel, or both. It should not silently add a privileged header and then help paste the text somewhere the header offers no protection.

**Matter workspaces.** These are per-matter folders, disabled by default for in-house users, in which case practice-level context is used. When they are enabled and no matter is active, Claude asks which matter the work is for, and the user runs `/product-legal:matter-workspace switch <slug>` or says `practice-level`. Claude loads the active matter's `matter.md` and writes outputs to `~/.claude/plugins/config/claude-for-legal/product-legal/matters/<matter-slug>/`. Another matter's files are off limits unless `Cross-matter context` is `on`.